The change-request form at a chain of veterinary clinics has a required field: "Ports to open from the internet." Tomás is filling it in because he wants Claude to call the appointment-booking tools that run as MCP servers on the clinics' private network, and he assumes that something outside will have to dial in.

With an MCP tunnel in Claude Enterprise, he can write "none." The tunnel stack, the set of components deployed on Kubernetes with Helm or on a Linux host with Docker Compose, needs no inbound firewall rules. It needs working DNS and a set of outbound connections. For example, `tunnel-client` connects out to `elm.relay.anthropic.com` and `maple.relay.anthropic.com` on 443 TCP, and `setup` connects out to `api.anthropic.com` on 443 TCP. Tomás's request should therefore cover name resolution and outgoing rules only.